**Q: Design review is Thursday and we're split between two checkout approaches. I assumed I'd need a separate Claude Design project for each. Is that right?**

You don't need separate designs. Ask Claude Design to put each approach on its own artboard, the area of the canvas that holds a screen, and you and your reviewers can compare them side by side. For your case:

"Create two versions of this checkout flow on separate artboards, one single-page and one multi-step, so I can compare them in a design review."

The same request works with more options. You could ask for three layouts of a user profile page, one card-based, one with a left sidebar and one with top tab navigation, and add "Put each on its own artboard."